**Q: I wanted to upgrade a teammate on our legacy Claude Enterprise plan, but "Chat + Claude Code" isn't even a choice in the Tier dropdown. Why would it be missing?**

The **Tier** dropdown in Organization settings > Members lists only the seat types your plan already owns. On a legacy plan that uses the Chat and Chat + Claude Code types, a missing option indicates that your plan has no seats of that type, and one has to be purchased first. An Owner or Primary Owner adds seats under Organization settings > Organization and access.

Running out is a different case. When the plan does include Chat + Claude Code seats but all of them are assigned, you'll be prompted to purchase another.